A mobile app studio generates one GitHub repository per client app and names each one in a list Claude may edit from Slack. Adding entry 1,001 returns `400` with `repository_limit_exceeded`.

Update Bundle Repositories in the Claude Tag API (beta, Claude Enterprise organizations only) limits a Bundle, the access attached to Slack channels, only on updates that add an entry:

| Limit | Value |
| --- | --- |
| Distinct entries in a list you add to | 1,000 |
| GitHub organizations and personal accounts with access | 32 |
| Individually named write-access repositories per organization or account | 5,000 |
| Read-only repositories per organization or account | 5,000 |

An `owner/*` entry counts once toward the 1,000, so it can replace that owner's individual names; the write access list can't hold both forms. The other three limits also count access that reads of the lists leave out.